# Questions from developers running a local MCP server in Python

**Why doesn't `print()` output appear while my server runs?**

In the MCP Python SDK, `mcp.run()` starts the server over stdio, short for standard input and output. An app such as Claude Code launches the server on the same computer, sends messages to its standard input and reads answers from its standard output. That stream goes to the app instead of a terminal, and only MCP messages belong on it.

**What should a tool use for logging?**

Python's `logging` module. It writes every line to standard error without delay, and apps can display that separate stream as the server's log.

```python
import logging

logger = logging.getLogger(__name__)

# Inside a tool:
logger.info("Searching rooms")  # goes to standard error right away
print("Searching rooms")        # doesn't show up while the server runs
```

**Can I log the API key while debugging?**

No. A log is one of the places a key can leak from, along with URLs and committed code. If the API behind the server needs a key, put it in an environment variable for the server to read.

**The server works locally. What is left before colleagues connect?**

The MCP specification requires every server to have four protections. For a meeting room booking server they look like this:

- Input validation rejects values such as hour 99.
- Access control limits booking to people who are permitted to book.
- Rate limiting on tool calls stops one caller from taking every room.
- Output sanitizing keeps a room name from the API from passing instructions to Claude.